**Can I report the aggregate score from my eval's manifest?**

*The eval run for my Claude app writes a manifest with an overall score already in it. Why would I calculate that again?*

Because the aggregate field can be wrong in ways that are hard to spot. Recompute the headline number yourself from the per-instance values in `results.jsonl`, the raw per-case results, and report that figure. Aggregation mixups, such as a sum where a mean was intended, produce spectacular phantom results. They look exactly like a breakthrough until someone checks them by hand. This recomputation is one of the checks that must pass before the first round of hill-climbing, the loop in which you change the app and re-run a fixed eval.